# Design note: what an omitted `multiagent` setting means in Claude Managed Agents

Tooling that updates agents in Claude Managed Agents (beta) has to treat omission carefully. The `multiagent` block configures subagents, workflow runs and the advisor (a model consulted for guidance), and leaving out a field has opposite effects depending on the agent's current type.

| Left out of the update | Agent moving from `coordinator` to `multiagent_20261001` | Agent already on `multiagent_20261001` |
| --- | --- | --- |
| `advisor` | Advisor is disabled | Advisor is kept |
| `subagents.predefined_agents` | List is emptied; listed subagents are lost | Stored value is kept |

**During the move.** The update swaps out the whole block, and defaults fill every gap. Migration code should read the current list of agents and the advisor's model first, then send both again in the new block.

**After the move.** Updates can be partial, because unsent settings retain what is stored. One consequence is that removal must be explicit. An update without `advisor` leaves the advisor as it was, and this body is what removes it:

```json
{
  "multiagent": {
    "type": "multiagent_20261001",
    "advisor": { "type": "disabled" }
  }
}
```

There is no need to include `subagents` or `workflows` alongside it.

**Rule for the tool.** Check the agent's stored `multiagent.type` before building the request. Send a complete block when the type changes to `multiagent_20261001`, and allow partial blocks only when the agent already has that type.

**Sessions.** The move to `multiagent_20261001` leaves existing sessions as they are. A check that the migration worked therefore has to run in a session created after the update.